**Q: Passing a plain string to `anthropic.NewUserMessage` seemed like the obvious move. What does that function actually want?**

It wants content blocks, the units that make up a message. In the Anthropic Go SDK, text goes through `anthropic.NewTextBlock` first:

```go
messages := []anthropic.MessageParam{
	anthropic.NewUserMessage(anthropic.NewTextBlock("What is a quaternion?")),
}
```

The same constructor also builds the user turn that returns tool output to Claude. In that case you collect the results in a `[]anthropic.ContentBlockParamUnion` and expand the slice with `...`:

```go
toolResults := []anthropic.ContentBlockParamUnion{}
// append one result per tool call
messages = append(messages, anthropic.NewUserMessage(toolResults...))
```

Either way, the value it returns goes into the `[]anthropic.MessageParam` slice that you assign to `Messages`.